Sofia, a computational biologist, uses an AI chat for a routine analysis, prompting it one step after another. It helps, but the moment she leaves for a meeting the work stops.

That limit is the subject of "Learn to work agentically," a section of AI Fluency for Scientists, the beta course on Claude Academy. In a chat, the user directs every step, so the AI saves time only while the user is there. The section shows how to hand over a whole workflow and how to know whether the result can be trusted. At the end, Sofia would have a tested skill that does part of her work the way she would do it, and an agent that reports on her field every week.